**Finance just froze headcount, yet leadership wants weekend and overnight chat coverage plus capacity for renewal season. Is this a case for Claude?**

Both demands match indicators that Anthropic's customer support agent guide lists for automating portions of support with an LLM such as Claude.

The first is a 24/7 availability requirement. Staffing human agents for continuous coverage can be costly and challenging, whereas Claude can provide support at any hour without fatigue. The second is rapid scaling during peak periods: Claude can take on sudden jumps in query volume without your hiring and training additional staff.

Note the scope, though. These indicators argue for automating portions of the customer support process, so plan which parts of the overnight and renewal-season load Claude should take.